Costs at Dmitri's catering company feel higher than they used to, yet he cannot tell which kind of spending is responsible. All of his expenses are recorded in FreshBooks.

He can put the question to Claude through the FreshBooks connector, which links Claude to a FreshBooks account. The connector's marketplace listing, under the heading "Understand Where Your Money Goes," says a user can ask Claude to break expenses down by category. The listing gives two purposes for this breakdown: seeing what is driving costs, and spotting trends before they become problems. Dmitri's request can be in ordinary words, for example "Break my expenses down by category." A category view suits his problem because it separates total spending into parts that he can compare.